An engineer building an internal IT helpdesk assistant is trying to get Claude Opus 5.6 running. The company's Google Cloud project is protected by VPC Service Controls, and the engineer wonders whether the usual setup checklist will be enough. The assistant calls Claude Models on Google Cloud (Google managed), which Google operates within Agent Platform.

An extra action is required. Claude Opus 5.6 returns a 403 error on this offering until data sharing is turned on, except for projects approved for zero data retention. Data sharing gives Anthropic access to prompts to the model and its responses, and VPC Service Controls blocks it by default.

For a protected project, the fix is to file a support case with Google Cloud to allow data sharing. That comes in addition to the regular steps: the Advanced AI Safety Addendum, enabling the model, and a `setPublisherModelConfig` request per location.